Hannah administers Claude Enterprise for a game studio and wants the gameplay and tools teams to have Claude Code. She hesitates because she doesn't know their repositories and can't say what a coding tool should touch in them.

She doesn't have to. Claude Code takes the same grant as any other surface (a place where members use Claude): Hannah turns it on for the organization, then attaches it to the roles of the two groups. Because Claude Code runs inside the engineering environment, it also carries a boundary configuration that the other surfaces don't have.

Those boundaries live in Claude Code's managed settings, usually written by the platform or engineering lead who knows each team's repositories. Hannah decides which groups get Claude Code, and the studio's platform lead configures which files, commands and network destinations it can reach for each group.